**What a Python notebook needs before it can send a PDF to Claude**

Before any PDF goes to the Claude API, a Python notebook needs the SDK installed, a client to make requests with, and a chosen model. Running `%pip install anthropic` handles the install, and three lines supply the client and the model name:

```python
from anthropic import Anthropic
client = Anthropic()
MODEL_NAME = "claude-sonnet-5-5"
```

Anthropic's Claude Cookbook PDF summarization notebook (August 15, 2023) starts exactly this way with the Anthropic Python SDK, then passes `client` and `MODEL_NAME` into its later request.